A developer who needs to write tool functions and schemas for Claude, handle message blocks and send tool results back can study these steps in Claude Academy's course "Claude with Google Cloud's Vertex AI". Nearby lessons deal with tools across multi-turn conversations, working with several tools, getting structured data through tools, and three specific tools: batch, text edit and web search. The module for all of this is "Tool use with Claude".